**`mcp__<server>__<tool>` names in Claude Code hooks**

`mcp__<server>__<tool>` is the pattern Claude Code uses to name tools that come from an MCP server. These tools show up as regular tools in tool events such as `PreToolUse`, so a hook's `matcher` accepts their names like any other. Three examples are `mcp__memory__create_entities` (the Memory server's create entities tool), `mcp__filesystem__read_file` (the Filesystem server's read file tool) and `mcp__github__search_repositories` (the GitHub server's search tool).

```json
{ "matcher": "mcp__memory__create_entities" }
```